`organic-traffic-get-started` is the setup skill of the Windsor.ai for Organic Traffic plugin in the Claude marketplace. It takes a user from initial setup through to a first answer. The steps include signing in to the Windsor.ai organic traffic MCP (Model Context Protocol) server and connecting or reconnecting data sources such as Google Search Console, Google Analytics 4 (GA4) and Google Business Profile.